**"Classifier fallback and billing for Claude Fable 5"**

"Classifier fallback and billing for Claude Fable 5" is a guide in Anthropic's cookbook for Claude Platform. It covers detecting a refused request and falling back to another model. Two placements of the fallback are treated: on the server and in the SDK. The guide is located at https://platform.claude.com/cookbook/fable-5-fallback-billing-guide.